A hotel group's guest-messaging bot sends every Claude request through a small gateway, and the gateway's throttle numbers were copied into a Helm chart last year. Nobody is sure they are still right.

They might not be, because Anthropic can adjust an organization's Claude API rate limits, and hardcoded values drift when that happens. The Rate Limits API, part of the Admin API, returns the limits currently configured. The gateway should read them once at startup and again on a schedule, replacing its stored numbers each time. In the Python SDK:

```python
client = anthropic.Anthropic()

for entry in client.organization.rate_limits.list():
    for limit in entry.limits:
        print(entry.group.type, limit.type, limit.value)
```

The default client reads the Admin API key from `ANTHROPIC_API_KEY`. A key scoped to a single workspace doesn't work for this call.